An orchard cooperative has agreed to pay for the Claude requests that a harvest-planning app makes on its behalf. The app's database knows the cooperative by an internal customer ID, and the developer needs a matching record on Claude Platform before sending anyone to approve.

That record is a user profile: an entry in your own organization that stands for one customer. Creating it is the first step of Linked billing (Claude Platform OAuth beta), which bills requests to the customer's Claude organization. With the Python SDK:

```python
client = anthropic.Anthropic()

profile = client.user_profiles.create(
    name="Example Customer Inc.",
    external_user_details={"reference_id": "cust_2abc3def"},
)

print(profile.id)
```

`reference_id` holds your own ID for the customer. Create one profile for each Claude organization that will link. If the cooperative already has a profile, skip the call and link the existing one, which works unless that profile is archived. Parameters can change during the beta.